A civil engineer named Tobias uses Claude through his firm's Enterprise plan. After three months of bridge load questions, abandoned drafts and test prompts, his list of past chats is so long that the useful ones are hard to spot. He wants to tidy it up and wonders what exactly happens when he removes something.

Claude Team and Enterprise plans let users delete their own chats, and deleting a chat takes it out of the visible conversation history in the product. That is the right tool for clearing away clutter. Tobias should keep one limit in mind, though: the visible history is not the only place where data lives. Anthropic also retains data in its backend systems, so a chat disappearing from his list does not by itself mean that nothing is held on Anthropic's side.